**Timeline of a hosted session scripted with ZoomMtg**

This sequence follows an example training session embedded with the Zoom Meeting SDK Web Client View, the full-page Zoom interface controlled by the global `ZoomMtg` object. The methods are those in the Zoom plugin's Client View skill; the order is illustrative.

**Just after joining.** The app trims the interface. Passing `{ show: false }` to `showInviteFunction` and `showCalloutFunction` hides the invite and callout buttons, while `{ show: true }` passed to `showMeetingHeader` and `showJoinAudioFunction` shows the header and the join audio button. For a German-speaking group, `ZoomMtg.reRender({ lang: 'de-DE' })` re-renders the interface with the new language option.

**Lecture begins.** The meeting is locked and everyone is muted.

```javascript
ZoomMtg.lockMeeting({ lock: true });
ZoomMtg.muteAll({ muteAll: true });
```

A single person is muted with `mute({ userId, mute: true })`. `stopIncomingAudio({ stop: true })` stops incoming audio, and `mirrorVideo({ mirror: true })` mirrors video.

**Group work.** `createBreakoutRoom` receives a `rooms` array of objects that each have a `name`, and `openBreakoutRooms({})` opens them. Users enter with `joinBreakoutRoom({ roomId })` and exit with `leaveBreakoutRoom({})`. `moveUserToBreakoutRoom` sends a user to a given `roomId`, and `getBreakoutRoomStatus({ success })` reports the rooms' status.

**Regrouping.** `closeBreakoutRooms({})` closes the rooms.

**Wrap-up.** Attendees depart through `ZoomMtg.leaveMeeting({})`. The trainer calls `ZoomMtg.endMeeting({})`, which ends the meeting and is available to the host only.